Before trusting her merge function, Ingrid, who builds document search for an engineering consultancy, wants a small case with known answers to check by hand.

Claude Academy's "Claude with Amazon Bedrock" course has one for Reciprocal Rank Fusion (RRF), which scores each chunk by summing 1/(k + rank) across search systems. In the example, k is 1. The `VectorIndex` (semantic search) ranks Section 2, Section 7, Section 6. The `BM25Index` (lexical search) ranks Section 6, Section 2, Section 7. The scores are:

```
Section 2: 1.0/(1+1) + 1.0/(1+2) = 0.833
Section 7: 1.0/(1+2) + 1.0/(1+3) = 0.583
Section 6: 1.0/(1+3) + 1.0/(1+1) = 0.75
```

Sorted from highest to lowest, the final ranking is Section 2 first, Section 6 second and Section 7 third. Ingrid's function should reproduce that order and those values when given the same two lists.